# State Medicaid inputs to the fraud-detection skill

The fraud-detection skill in Anthropic's `anthropics/healthcare` repository runs numbered detectors, which are deterministic checks that join claims against public reference data. Its Medicaid inputs come from three different kinds of publisher, and REFERENCE-DATA.md describes each one.

**Exclusion lists.** Detector D3 needs to know which providers a state Medicaid program has sanctioned or terminated. OpenSanctions gathers about 30 of these state lists into a single normalized feed, with one URL per state:

```
https://data.opensanctions.org/datasets/latest/us_<st>_med_exclusions/targets.simple.csv
```

A source declared with `kind: "opensanctions-medicaid"` loops over its `states[]` array and unions every file into the `state_medicaid_exclusions` table. The feed is licensed CC-BY-NC, which permits non-commercial use. For production, the document says to take the underlying lists straight from each state's OIG or Medicaid Integrity page, and it points to the source index that ProviderTrust maintains at `https://www.providertrust.com/exclusion-sources/`.

**Policy text.** Adjudication, the stage where Claude reviews a detector's findings against policy prose, relies on state Medicaid policy text for D4, D19, D20 and D23. That text is spread over 51 state sites built on roughly 7 distinct architectures. Every state has a config, `state-policy/<st>.json`, recording its `index` URL, its `docs[]` list, `fetchVia` and `siteArchitecture`, and `STATES.md` carries the full per-state table. These configs go stale: sites get restructured, document IDs rotate, and monthly releases change the path.

**Pharmacy and utilization data.** This group comes from data.medicaid.gov, which exposes a DKAN catalog under `https://data.medicaid.gov/api/1/…`, whereas data.cms.gov uses DCAT. Datasets are still resolved by title, but the JSON has a different shape. The skill pulls this data on demand for each detector and keeps it out of the bulk `SOURCES` list in `fetch-reference.js`.